**`actor` and `actor_type` alongside other grouping dimensions**

`actor` and `actor_type` are dimensions of the beta Usage and Cost Analytics API that describe the identity behind a request. Either can be grouped together with other dimensions, on usage as well as cost, which is one reason for Claude Enterprise organizations to move off the legacy reports. This Python call pairs `actor` with `product` for September 2026 and keeps only users:

```python
import anthropic

client = anthropic.Anthropic()

rows = client.beta.organization.analytics.cost.list(
    starting_at="2026-09-01T00:00:00Z",
    ending_at="2026-10-01T00:00:00Z",
    actor_types=["user_actor"],
    group_by=["actor", "product"],
    limit=100,
)
```

The rows give the month's cost per user and product.